**Who can add shared skills and connectors for our whole Claude Enterprise organization? I'd like our tooling team to own that.**

Give the tooling team a custom role with the Libraries admin permission at "Can manage." They can then add, edit, and remove organization-shared skills, plugins, and connectors. Managing Libraries also includes directory management, which covers submitting and managing directory listings, so the team receives that ability too.

For people who only need to look, "Can view" on Libraries shows organization plugins and skills, marketplaces, publish requests, and connectors in read-only form.

You set the level on the role's Permissions tab and assign the role to the team's group. It applies only to members whose role is set to "Custom."